# Design note: rolling out Claude Code spell checking through managed settings

**Goal.** Every engineer in the organization sees misspelled words underlined in Claude Code's prompt input, in a color that is distinct from error text.

**Mechanism.** Managed settings are the settings an organization distributes to its Claude Code users. Adding `spellcheck` to one of the managed settings sources turns the feature on for each user who receives them, and those users have no way to turn it off.

```json
{
  "spellcheck": { "enabled": true, "color": "yellow" }
}
```

**Underline color.** Without a `color` field, the underline takes the error color of the user's theme. The field accepts a name such as `yellow`, or a value in one of the forms `#rrggbb`, `#rgb`, `rgb(r,g,b)`, `ansi256(n)`, or `ansi:<name>`. An unrecognized value falls back to the theme's error color, so check the result after a change. Because the managed `spellcheck` setting outranks `--settings` and user settings and no fields are combined, a `color` that a user sets personally has no effect.

**Machine requirement.** The setting alone underlines nothing. Each machine needs aspell, hunspell, or ispell installed and on the `PATH`.

**Company vocabulary.** Claude Code keeps no spelling list, so the checker's verdict decides what counts as misspelled. An engineer who wants an internal term accepted adds it to the checker's personal dictionary, using the steps in that checker's documentation. The new word takes effect once the engineer restarts Claude Code.